A procurement lead's company has agreed to a spending commitment with Anthropic, and he wants to know whether Claude usage in the team's Railway account can count against it, and whether Railway's own charges would be folded in too.

Railway's linked billing, currently in beta, covers part of this. Once a Claude Platform organization that Anthropic bills directly is linked in Railway, Anthropic bills the Claude usage there, and the customer can use an existing Anthropic commitment for it or pay as you go. Two limits apply. Some credits can't be used for this usage, so he should not assume that every credit on the account will count. Also, any subscription that Railway charges is billed separately, so it would not appear on the Anthropic bill and needs its own line in his budget.